An operations developer's progress board for a Claude agent treats every tool reply as a new checklist item. It crashes on replies with no data and shows rows for items that failed to be created.

A todo tracker in the Python Agent SDK should filter results first. It skips a `ToolResultBlock` in three cases: no `TaskCreate` call is waiting for it in the tracker's `pending_creates` dict, `block.is_error` is true, or the structured output holds no task ID. Otherwise the task is added as `"pending"`.

```python
def handle_tool_result(self, block: ToolResultBlock, tool_use_result):
    create = self.pending_creates.pop(block.tool_use_id, None)
    if create is None or block.is_error:
        return
    task = (tool_use_result or {}).get("task") or {}
    if not task.get("id"):
        return
    self.tasks[task["id"]] = {**create, "status": "pending"}
```

The two `or {}` fallbacks guard against missing output. `TaskCreate` is default only on Claude Opus 4.7, Claude Sonnet 4.6, Claude Haiku 4.5 and earlier models; others require opting in.